**Quick check: when one Claude Code mod uses another mod's noun, like `diff` calling telemetry, it just reads the other mod's types rather than keeping a copy?**

Correct. The calling mod reads the same noun contract, the providing mod's `types/index.d.ts`, and never copies it. This works because `mods/tsconfig.json` in the anthropics/claude-code repository includes the pattern `*/types/**/*.d.ts`. As a result, a call such as `$.telemetry.log(…)` inside the `diff` mod is typed against the `telemetry` mod's contract as that contract currently stands. When a helper has to refer to one of those types by name, it imports the type from the providing mod's types folder by path.